Defenders and attackers can both draw on the same agentic coding capabilities. On one side, more powerful and better-aligned models make it easier to build security into products; on the other, those capabilities can help attackers scale what they do. Anthropic describes this as security changing in two directions at once, the subject of Trend 8 in its 2026 Agentic Coding Trends Report.